Turning a report into a dashboard that can be shared, and into follow-up tasks a team can act on, is among the topics Anthropic lists for one of its marketing webinars. Another listed topic is initial setup: equipping Claude Cowork with the connectors and skills required by marketing ops workflows. Both are taught in "Claude for Marketing Ops and Analytics", which is available on demand.